**Decision guide: getting a very long response from the Claude API**

Every Claude API request carries a `max_tokens` value that limits the length of the reply. A response whose `stop_reason` is `max_tokens` ran into that limit, and its text can end partway through what was asked for. What to do next depends on the model.

| Situation | Approach |
|---|---|
| Claude Opus 5.5, Claude Sonnet 5.5, Claude Fable 5.1 or Claude Haiku 5.5, with a small `max_tokens` | Raise `max_tokens`. These models allow up to 128K output tokens. |
| One of those current models, and the reply is still cut off | Send a new user turn, for example "Continue exactly where you left off." |
| Legacy Claude Haiku 4.5 (`claude-haiku-4-5`) | Assistant-message prefill is available. |

**Start with the limit.** With as many as 128K output tokens permitted on current models, one request is normally enough, and no continuation logic is needed.

**Know where prefill belongs.** Prefill means closing the request with an assistant message for Claude to extend. The Claude Cookbook notebook "Sampling responses from Claude beyond the max tokens limit", dated May 8, 2024, demonstrates it on `claude-haiku-4-5`. There, a prompt for five stories of 1000 words or more each was sent with `max_tokens=4096`. The response reported `max_tokens` as its `stop_reason` and broke off midway through story five. The notebook's remedy was to resend that partial content as a prefill, producing output longer than a single request allowed. Claude Haiku 4.5 is the only model that accepts this prefill, so the pattern should not be carried into code that targets a current model.